**Q: Forking `managed-agents/assistant-ui`. What checks does it run on client-supplied IDs, and which must I keep?**

Every session-touching route in the assistant-ui × Claude Managed Agents quickstart (anthropics/claude-quickstarts) goes through `ownedSession()` in `lib/owned-session.ts`. That function accepts a session ID only if it meets five conditions:

1. It looks like an ID.
2. It resolves.
3. It belongs to the quickstart's agent.
4. It carries the metadata tag.
5. It is not archived.

The file download route adds a second check: the requested file must belong to that session. The quickstart's setup guide says forks should keep both checks in the path of anything that takes an ID from a client, since the server's Anthropic credentials can see every session in the workspace.